**A mounted disk or folder inside a Claude Code worktree**

A disk or folder mounted within a worktree can cause Claude Code to report an error. Find the mount inside the worktree, unmount it, and try again once it is gone. You can recognize this case by the wording of the error, which includes either `is mounted in the worktree` or `has something mounted at`. Whichever phrase shows up, unmounting comes before the retry.